**Checklist: cleaning up a system prompt after moving to a newer Claude model**

An application that switches to a newer model on the Claude API often keeps the prompt it had before, and that carries a cost. Prompts written for an older model make a newer one over-work. Anthropic's support-desk evaluation showed the effect: prompts carried over without an audit cost noticeably more per ticket on the newer model, and accuracy did not change. The audited versions were cheaper and, in one migration, also more accurate.

1. **Audit the wording.** Run the `prompt-audit` subcommand of the `/claude-api` skill. It checks prompts, skills and tool descriptions for dated patterns and returns a report and a proposed diff. In a cost review it counts as one of the input-token levers. A small prompt surface that was audited recently does not need it.
2. **Remove paragraphs that describe the tools.** Each tool's schema is already rendered into the request. Prose that repeats it only enlarges the prefix, the part of the request that comes before the conversation.
3. **Reconsider any long embedded manual.** A large reference document sent with every prompt can move behind a tool or skill, so that the model retrieves sections on demand. Leave it inline if most calls consult most of it, because a document in the cached prefix is cheap. Leave it inline also if the eval (the project's quality test set) shows misses on cases that depend on rules the model must now go looking for.
4. **Roll out with care.** These edits change `system` or `tools`, so apply them to new conversations where possible. A conversation already in flight pays for a restarted cache, and on models that run the preserved-thinking check, the thinking blocks in its history become invalid.